Once Claude Fable 5.1 starts batching, a client that handles just the first tool call in a response leaves the others unanswered. Python SDK code covers them all by looping over `response.content` and acting on each block for which `block.type == "tool_use"`. The arguments of a call are found in `block.input`. Each outcome is matched to its call through `"tool_use_id": block.id` in a block of type `tool_result`. The collected blocks go back to the Claude API together, as `{"role": "user", "content": tool_results}`.